**Q: How far ahead does the renewal tracker in Claude for Legal look? And what else is there for contracts we've already got on the books?**

The window is 90 days: `/commercial-legal:renewal-tracker` shows contracts whose cancel-by deadlines fall within that period. It belongs to the commercial-legal plugin of Anthropic's Claude for Legal, which has two other commands worth knowing here. If a contract has been amended, `/commercial-legal:amendment-history` traces the changes across the base agreement and its amendments. If an issue in a contract needs someone else's decision, `/commercial-legal:escalation-flagger` routes the issue and drafts the ask.